**How do I get rid of the "Heads up" notes above my prompt in Claude Code? I enabled them a while ago and now I want them gone.**

Those notes come from "You should know", a mod (a plugin built into Claude Code) that is off by default and requires Claude Code v2.1.287 or later. Disable it at the Claude Code prompt:

```text
/plugin disable cc-plugin-you-should-know@builtin
```

You can also open `/plugin` and turn the plugin off from the **Built-in** tab.

Another route starts from a note itself. Choose **Dismiss** without opening **Learn more** first, and a `Dismissed.` line appears with a **Turn off suggestions** choice. Pick it promptly, because that line clears after 20 seconds.